**The first call works, the second returns 404**

Imagine a script whose request to `/v1/organizations/connectors` succeeds while its follow-up to `/v1/organizations/connector_request_blocks` comes back 404 Not Found. One possible cause is a header set on the first call only, since the Connectors API checks for its beta header on each request. The API is in beta for Claude Enterprise organizations, and those with HIPAA readiness enabled have no access to it. For an eligible organization, confirm that every call carries `anthropic-beta: ce-connectors-2026-09-16`.